`max_list_cost.amount` states the cap of a Claude Managed Agents session budget in minor currency units, which are cents. It must be an integer string above 0 without leading zeros: `"50"` is fifty cents, `"500"` is $5 and `"2500"` is $25.00. The field is a string so that float rounding is never applied, and a decimal form like `"25.00"` is rejected. Its companion, `max_list_cost.currency`, takes an uppercase ISO-4217 code, and only `USD` is supported.